**`Link` in the Desktop app and VS Code (Claude Code mods)**

`Link` is the element that a Claude Code mod (a plugin whose code can draw interface) uses to show a link, given an `href` and an optional `label`. The Desktop app and the VS Code extension draw it as plain text unless `href` passes three checks. It must be an `https:` URL or an `http://localhost` URL such as `http://localhost:3000`. It must contain no `@`, so write one in the path or query as `%40`. Its spelling must equal what `new URL(href).href` returns, though a missing `/` after the host is allowed. The terminal applies none of these checks.

```javascript
Link({ href: 'http://localhost:3000', label: 'Dev server' })
```